Priya runs the books for a small ceramics studio and wants help with routine finance checks, but some months she only has an exported file to work from. She wonders whether she needs a live connection to her accounts before she can use anything.

She does not. Orla Finance Ai Recipes, a plugin listed on the Claude marketplace, packages finance recipes as skills, each one built for a particular job such as checking supplier bills against a contract or deciding which bills are due this week. Every skill works on a file that the user attaches. When the Orla plugin is connected, the same skills work on live books. Priya can therefore attach a file and run a skill on it today, and connect the Orla plugin later if she wants the skills to work on her live books.